**Three mistaken beliefs about report-writing jobs in Claude Managed Agents**

These beliefs tend to appear when a Python developer sets up an agent to write a competitor-pricing report from live prices.

*"The built-in toolset is attached, so the agent can read the web."* The two web tools have their own switches. A job that depends on current web data needs `web_search` and `web_fetch` both set to `enabled: true` on the agent.

*"Once the web tools are enabled, every site is reachable."* The environment's networking mode still applies. With `limited` networking, those tools can contact only the hosts in `allowed_hosts`. An empty list means no page from `web_fetch` and no result from `web_search`. Adding the sites the job reads to `allowed_hosts` solves it, with a consequence worth knowing: each host on that list becomes reachable from the sandbox too.

*"A rubric needs a special structured format."* A rubric is the set of criteria that a `user.define_outcome` event supplies for grading, and a text rubric's `content` is an ordinary string. A Markdown starter, written to be tuned, can ask for the following:

- one `report.md` in /mnt/session/outputs/ as the only output;
- a source URL behind every claim;
- a summary table giving each competitor one row;
- prices current as of the run date, with every row stating where its price was read from;
- no placeholder text, TODOs or empty sections left behind.

The criteria on URLs and current prices depend on pages the agent can actually load, so the tool switches and the host list have to be in place before the outcome is sent.